**Q: Before I design a table for remote sessions, what columns does the Compliance API list response give me?**

`GET /v1/compliance/apps/sessions/remote`, available to Claude Enterprise organizations, returns a `data` array of sessions plus a `next_page` pagination token. Each session has twelve fields: `id`, `organization_uuid`, `user`, `agent_id`, `started_by_user`, `status`, `created_at`, `updated_at`, `product_surface`, `claude_project_id`, `scheduled_task_id` and `tags`. One entry looks like this:

```json
{
  "id": "cse_01WpQrStUvXyZaBcDeFgHjK6",
  "organization_uuid": "91012d09-e48b-438e-a489-1bebfd8fa6f9",
  "user": {
    "id": "user_01WxYzAbCdEfGhJkMnPqRsTu",
    "email_address": "user@example.com"
  },
  "agent_id": null,
  "started_by_user": null,
  "status": "active",
  "created_at": "2026-07-01T17:04:05Z",
  "updated_at": "2026-07-01T18:00:41Z",
  "product_surface": "cowork_remote",
  "claude_project_id": "claude_proj_01KGp4eZNug9ri4kE35RSppq",
  "scheduled_task_id": null,
  "tags": {}
}
```

This is metadata only. The conversation itself comes from the separate messages endpoint, `GET /v1/compliance/apps/sessions/remote/{session_id}/messages`. Ignore any extra fields that your handler doesn't expect.